**Worked example: moving Claude Code from an API key to a claude.ai login**

Priya starts Claude Code (v2.1.169 or later, the versions that show this message) and sees:

```text
Your organization has disabled API key authentication · Unset ANTHROPIC_API_KEY and run /login to sign in with your claude.ai account
```

Her Console organization's admin has turned API key authentication off, so the API rejects the key that her session sends. She runs `/login`, signs in, and gets the same error. Environment variables and the `apiKeyHelper` setting take precedence over `/login`, so the old key keeps winning for as long as it is set.

She works through the fix in order.

1. Because the message names `ANTHROPIC_API_KEY`, she clears it in her current macOS shell, deletes it from her shell profile or `.env` file, wherever it was set, and relaunches:

```bash
unset ANTHROPIC_API_KEY
claude
```

2. Inside the session she runs `/login` and signs in with her claude.ai account.
3. She runs `/status` and checks that the active credential is her subscription and no longer an API key.

Her colleague Tomas got the variant that says `Unset the apiKeyHelper setting`. `apiKeyHelper` supplies a key from a script, so his first step differs: he deletes the `apiKeyHelper` setting from his `settings.json`. The `/login` and `/status` steps are the same for him.

One item remains. Priya's team has automation that depends on API key authentication. For that need she asks the organization admin to re-enable API key authentication in the Console.